`rmcp::model`, `rmcp::service` and `rmcp::transport` are the three modules of the Rust MCP (Model Context Protocol) SDK that the client tutorial, docs version 2026-07-28, imports from. Seven names come from `model`, four from `service` and one from `transport`. The MCP `Tool` type is brought in under the alias `McpTool`.

```rust
use rmcp::model::{
    CallToolRequestParams, CallToolResult, ClientCapabilities, ClientConfig, Implementation,
    ProtocolVersion, Tool as McpTool,
};
use rmcp::service::{ClientLifecycleMode, ClientServiceExt, RoleClient, RunningService};
use rmcp::transport::TokioChildProcess;
```